**`/resume` and permission mode inside a Claude Code session**

`/resume` switches to a different conversation from inside an active Claude Code session. With or without an argument, the conversation you switch to continues in your current session's permission mode. A conversation that ended in plan mode is the exception and resumes in plan mode, even if you launched with `--permission-mode` or `--dangerously-skip-permissions`.

That exception doesn't apply to a conversation already open earlier in this run of Claude Code, such as the one you started in or one you left with `/clear` or `/resume`. It takes your current mode instead. A background session that is still running keeps its own mode.